A detection engineer maintains the checks that flag risky conditions in her company's assets. She wants to write a new check, revise an old one, run them and inspect the outcomes, and she wonders whether Claude can reach each of those steps.

Her checks live in JupiterOne, a risk management platform built around a queryable graph of assets, where they are called detection rules. The JupiterOne connector for Claude lets users create and evaluate detection rules in natural language, and it provides eight rule tools:

- Writing and changing: `create-inline-question-rule`, `update-inline-question-rule`
- Running: `evaluate-rule`
- Finding and reading rules: `list-rules`, `get-rule-details`
- Reviewing evaluations: `list-rule-evaluations`, `get-rule-evaluation-details`, `get-rule-evaluation-query-results`

Together the names cover writing, revising, running and inspecting. The marketplace listing notes that every action, rule changes included, runs with her existing JupiterOne user permissions.